**Briefing for a cloud account owner: the boundaries around an EFS bucket**

You're being asked to host an Amazon S3 bucket for Enterprise Frontier Safeguards (EFS), a beta Anthropic feature whose customer-owned storage keeps a workspace's Sealed Safety Data in your AWS account. Anthropic operates in the bucket through seven IAM roles. Four boundaries define the arrangement.

**Entry.** A caller has to be a role in Anthropic's AWS account, `804820989669`, inside Anthropic's AWS organization. Six of the roles trust callers whose names start with `anthropic-storage-broker-`, and the `review` role trusts `anthropic-review-broker-` instead. Your external ID is required every time, along with a source identity from the set that role permits. Your setup file shows each full policy.

**Permanent deletion.** Four roles have it, each within its own area:

- `media-erasure` removes object versions under `media/`.
- `verify` removes test objects and their versions under `verify/`.
- `transcripts` removes Transcript versions under `transcripts/`.
- `review` removes Safety Cases, summaries and Safety Notices.

The `maintenance` role is outside this group. It adds delete markers and leaves every object version in place.

**Transcripts.** The `transcripts` role writes them and can list their versions. It holds `kms:GenerateDataKey` and `kms:Decrypt` on the bucket's KMS key, but reading a Transcript is beyond its permissions. The `review` role can't read one either.

**Your own changes.** The last boundary applies to you. After the bucket and roles are created, don't modify the bucket, its bucket policy, its KMS key's policy or the roles. You may set `ReviewExpiryDays`, and that is the sole exception. Any other change that Anthropic's checks find causes them to fail.